A birdwatching journal app has a field-notes assistant with a long system prompt written for its current model. The developer wonders what `claude-opus-5-6` produces with the same tools and no prompt at all, and is about to build a second assistant just to find out.

One Python call to Claude Managed Agents covers the experiment, using the `agent_with_overrides` form that changes configuration for a single session:

```python
session = client.beta.sessions.create(
    agent={
        "type": "agent_with_overrides",
        "id": agent.id,
        "model": "claude-opus-5-6",
        "system": None,
    },
    environment_id=environment_id,
)
```

No `version` is given, so the session starts from the agent's latest version. The model is replaced, and `None` clears the system prompt. The omitted `tools`, `mcp_servers` and `skills` are inherited from the agent. Since this `model` override states no `effort` or `inference_geo`, the session uses the model's default effort level and the workspace's default inference geo.